**Rejecting an app without being asked**

To keep Claude's screen control away from a particular app and skip the approval prompt for it, list that app in Claude Desktop's settings. Direct interaction with the listed app is then blocked. The block doesn't cover indirect effects, because something Claude does in an allowed app can still have an effect on the listed one. The list is called **Denied apps**, and it is in the **Computer use** section under **Settings > Capabilities**.